**Claude for iOS, Claude for Android, and plugins**

Claude for iOS and Claude for Android don't display the **Continue with Claude** dialog box that sign-up from your connector (beta) offers to people adding a connector. The box is also skipped when someone adds a plugin, meaning a bundle of connectors and tools, that contains your connector together with other ones. In that plugin case the skip may be temporary, since the box can still come up later while the plugin is being set up.